**`RemoteTrigger` output in the Claude Agent SDK for TypeScript**

`RemoteTrigger` returns the API response for its trigger operation, typed in the TypeScript Agent SDK as `RemoteTriggerOutput`. The response status is in `status`, which is a number. The response body is in `json`, which is typed as a string and not as a parsed object. A third field, the string `summary`, is optional.

```typescript
type RemoteTriggerOutput = {
  status: number;
  json: string;
  summary?: string;
};
```